How far may the eval score move when a Claude app switches to a cheaper configuration? The developer answers that before anything runs, by naming a range around the score of the current (incumbent) configuration. The candidate's held-out score must then fall within that range, or the change is rejected regardless of the saving. Among the three adoption gates of an eval-driven cost-reduction search, this requirement is the quality band.